**A rule change hasn't reached a session that is already open**

Viktor updated the rules that his company's policy program serves. The program is set to re-run every five minutes, but half an hour later a colleague's open Claude Code session still follows the old rules and shows no sign of stopping.

The program is a `policyHelper`, and `refreshIntervalMs` makes Claude Code re-run it in the background. When a background refresh fails, Claude Code keeps the last successful policy in effect. This differs from a failed startup run, where Claude Code refuses to start.

Viktor asks the colleague to run `/status`, which shows the failing refresh with its reason until a refresh succeeds. Each refresh runs under the same `timeoutMs` and the same failure rules as the startup run, so a slow response, a non-zero exit, or malformed JSON would each cause it.